Five pieces of information go into a new hire's onboarding plan in Anthropic's HR plugin: who is starting, what position they hold, which team they are joining, when they start and who their manager is. Name, role, team, start date and manager are the inputs requested from the user by the `/onboarding` skill, part of the `human-resources` plugin in the anthropics/knowledge-work-plugins repository on GitHub.